**Worked example: a request with no tiers and no data**

Suppose a teacher uploads a science lesson and asks for it to be differentiated, without naming tiers, learner needs or any assessment results. The science reference of Anthropic's `k12-lesson-differentiation` skill prescribes the response under rule R8, scope and defaults.

Because tier scope is unspecified, Claude is to ask one combined question before generating anything:

> "I'll differentiate this into below / at / above grade-level tiers — are those the right three? And any specific learner needs I should know about (ELL levels, IEP goal areas)? If not, I'll apply UDL defaults (sentence supports and vocabulary support across all tiers)."

ELL refers to English language learners, IEP to Individualized Education Programs and UDL to Universal Design for Learning. Had the teacher already specified scope, Claude would skip the question, apply defaults silently and proceed.

The teacher agrees to the three tiers and adds nothing else, so the defaults apply. All three student worksheets, not only Below, receive CER (claim, evidence, reasoning) sentence supports and a vocabulary glossary. The whole lesson is covered: every phase plus the exit ticket or CER task. In this example OpenSciEd use has not been confirmed, so that curriculum's structure is not applied.

With no formative assessment data, the Below tier is designed for an assumed student. That student can observe the phenomenon without yet naming the mechanism, and likely holds at least one common misconception for the disciplinary core idea. Connecting an observation to a model or CER independently requires structure, and the proximate conceptual prerequisite may not be secure.